Five dollars is written `"500"` in a Claude Managed Agents (beta) session budget. A developer who types `"25000"` expecting a $25,000 ceiling gets $250.00, and any dynamic workflow runs pause as soon as the session reaches that lower figure. The mismatch comes from the unit: the budget counts cents. The field that holds the figure is `max_list_cost.amount`, shown here as a fragment set to $5:

```json
"max_list_cost": {"amount": "500"}
```